**Where do I tell the Claude Files API that my upload is plain text? I don't see an obvious MIME option on `upload()` in PHP.**

You set it on the `FileParam` object that you pass as `file:`. In the Anthropic PHP SDK, both ways of building a `FileParam` accept a `contentType:` named argument: `FileParam::fromResource()` for an open file handle, and `FileParam::fromString()` for content held in memory. A text file uses `'text/plain'`:

```php
use Anthropic\Core\FileParam;

$fromDisk = FileParam::fromResource(fopen('upload_me.txt', 'r'), contentType: 'text/plain');
$fromMemory = FileParam::fromString($content, 'name.txt', contentType: 'text/plain');

$file = $client->files->upload(file: $fromDisk);
```

Either object can go into `$client->files->upload()`. The Files API is out of beta, so no beta header is involved on SDK 0.43.0 or later.